A dashboard that groups refused Claude API requests by kind needs the refusal's category, and perhaps its explanation as well. Java code first confirms the refusal by comparing the stop reason with `Optional.of(StopReason.REFUSAL)`, and then reads the structured details that accompany it.

```java
if (response.stopReason().equals(Optional.of(StopReason.REFUSAL))) {
    response.stopDetails().ifPresent(details -> {
        details.category().ifPresent(c -> System.out.println(c));
        details.explanation().ifPresent(e -> System.out.println(e));
    });
}
```

Neither field is a bare value, so each gets its own `.ifPresent(...)`, as does the enclosing object. The Claude Java SDK accessor for that object is `stopDetails()`.